**`formulae.brew.sh` and Claude Code**

`formulae.brew.sh` is the host that Claude Code contacts to check for a newer version when it was installed through Homebrew. Update version checks are the only use listed for it among Claude Code's network requirements. Installs made by any other method do not contact the host, so a firewall or proxy allowlist needs the entry only for machines that run a Homebrew install of Claude Code.